Merging is a step that you perform by hand when Claude Code has been tending your pull request. Your permissions and the repository's branch rules decide what is able to merge. The signal to look for is a message in your session, which Claude can send when the checks are passing and the comments have answers. This holds for a watch started with either `/ship` or `/steward`.